Legal document generation, natural language account management, and automated content moderation were three AI applications under exploration at Gumroad. Two more were aimed at creators directly: help with improving product descriptions and with generating new product ideas. Founder and CEO Sahil Lavingia named all five as prospects for the e-commerce platform in Anthropic's case study about Gumroad and Claude.